Thirty days of sales shown with the catalog categories, the list of locations, the destinations that payouts go to, and the ledger accounts not yet mapped: an accounting firm can review all of these when preparing a new Square account for booking. They come together in a single look that is read-only. This preparation step belongs to Numbers Game – Square, the Claude marketplace plugin also listed as NumbersGame MCP Square.